**From collected data to finished file: the last steps of the S&P Global tear-sheet skill**

The tear-sheet skill in the S&P Global plugin (GitHub repository anthropics/financial-services) builds a company profile in Word format. Its data queries are saved to intermediate files under `/tmp/tear-sheet/`. After the last query, the skill takes Claude through this sequence.

**Step 3b, calculate.** Claude reads every intermediate file back into context and derives all metrics in one pass reserved for calculation. New MCP queries are not allowed here.

**Step 3c, verify.** Before any document is generated, Claude opens each intermediate file with a separate read operation and prints a summary, with lines such as these:

```
calculations.csv:    ✓ (18 rows)
earnings.txt:        ✓ (populated)
relationships.txt:   ⚠ MISSING
```

The check is a soft gate. A file that the current audience type expects but that is missing or empty produces a warning, and the work continues. The warning makes lost data visible, while the tear sheet covers the gap with "N/A" and section skipping.

**Step 4, format.** Claude reads `/mnt/skills/public/docx/SKILL.md` for the mechanics of creating a docx (docx-js via Node). A critical rule applies at this point: every number is read from the files, which are the single source of truth, and memory of the earlier conversation is not used for financial data.

Length defaults to 1 page for Equity Research, where density is the convention, and 1-2 pages for IB / M&A, Corp Dev and Sales / BD. The user can override these, and each audience's reference file says which sections to cut first when content runs over.

**Delivery.** The document is named `[CompanyName]_TearSheet_[Audience]_[YYYYMMDD].docx`, saved to `/mnt/user-data/outputs/` and presented to the user.